# Troubleshooting: Errors from Get Project Tag Key

This entry covers failed calls to `GET /v1/organizations/apps/project_tag_keys/{project_tag_key_id}`, the Claude API endpoint that retrieves one project tag key defined by an organization in claude.ai.

## The response is 404

Two conditions specific to project tags make this endpoint answer `404`.

**The beta header is missing.** All requests need `anthropic-beta: ce-project-tags-2026-10-09`. Check this first when the call comes from curl or other hand-built HTTP code. The SDKs and the `ant` CLI already send the header for you.

**The organization has no access to project tags.** The Admin API for project tags is in beta, and it is offered to eligible Claude Enterprise organizations. An organization without access receives `404` even when the header is present and correct.

An archived tag key does not explain a `404`, because the endpoint retrieves archived keys as well.

## The response is 400 or 403

Read `error.details.error_code` in the response body. The endpoint lists two codes of its own:

| `error.details.error_code` | HTTP status |
|---|---|
| `cmek_key_disabled` | 400 |
| `sandbox_egress_restricted` | 403 |

Those two codes are not the only possible failures. Like any method of the Claude API, this one can also return the general HTTP errors, so look at the body before concluding which error occurred.

## Confirm the credential

While investigating any failure, check which key the request carries. The accepted credential is an Admin API key at the organization level, and it needs the `read:project_tags` scope.